**Why one API call is not enough for a memory-enabled agent**

When Claude asks to read or write a memory file, the application has to carry out the request and return the outcome, because the Claude API memory tool (`memory_20250818`) is client-side. Results go back in a message with the role `"user"`, followed by another call to `client.beta.messages.create`. This repeats until a response holds no block of type `"tool_use"`. That cycle is the agent's tool-use loop, shown for the beta memory tool in a Claude Cookbook tutorial dated May 22, 2025. This Python fragment runs inside `while True:` after each response:

```python
tool_results = []
for content in response.content:
    if content.type == "tool_use":
        result = self._execute_tool_use(content)  # application code
        tool_results.append({...})
if tool_results:
    self.messages.append({"role": "user", "content": tool_results})
else:
    break
```